**Get External Key on Claude Platform on AWS**

On Claude Platform on AWS, the beta Get External Key endpoint is reached at `aws-external-anthropic.$AWS_REGION.api.aws`, and the request is signed with AWS SigV4. Curl signs it through `--aws-sigv4` using the access key ID and secret passed to `--user`. The call also sends the session token in `x-amz-security-token` and a workspace ID in `anthropic-workspace-id`. It retrieves one CMEK external key config by ID.

```bash
curl https://aws-external-anthropic.$AWS_REGION.api.aws/v1/organizations/external_keys/$EXTERNAL_KEY_ID \
    -H 'anthropic-version: 2026-10-21' \
    --aws-sigv4 "aws:amz:$AWS_REGION:aws-external-anthropic" \
    --user "$AWS_ACCESS_KEY_ID:$AWS_SECRET_ACCESS_KEY" \
    -H "x-amz-security-token: $AWS_SESSION_TOKEN" \
    -H "anthropic-workspace-id: $ANTHROPIC_AWS_WORKSPACE_ID"
```